**Q: Can Claude Code apply our server-managed settings and our on-disk policy file together, rather than picking one?**

It can, on Claude Code v2.1.242 or later. Set the `managedSourcesBehavior` key to `"merge"`:

```json
{
  "managedSourcesBehavior": "merge"
}
```

With this value, each admin source that delivers a policy key contributes, and Claude Code combines them by kind of key. Admin sources are remote settings (server-managed settings from claude.ai or a Claude apps gateway), MDM or OS-level policies, and managed settings files. A policy key is any settings key except `managedSourcesBehavior` and `wslInheritsWindowsSettings`.

The HKCU registry stays out of the merge, since users can write to it and it isn't an admin source. Without this setting, the default `"first-wins"` selects one source by rank.